**Worked Example: A LinkedIn Post with an Image, Using Taplio and Claude**

Suppose a user has the Taplio plugin for Claude and wants to turn an idea into a LinkedIn post with a picture. The job passes through three stages.

**Stage one is the draft.** The user describes the idea and asks Claude to write it up. For work on drafts, the plugin gives Claude eight tools: `create_draft`, `get_draft`, `list_drafts`, `update_draft`, `delete_draft`, `schedule_draft`, `unschedule` and `publish_draft`.

**Stage two is the image.** Taplio says that media stays in the chat. Claude opens a panel, and what the user does next depends on where the picture is. If it already belongs to the library the user has built, the panel shows that library. If it is a new file, the panel offers a drop zone. Either way, according to Taplio, it lands straight on the draft. The plugin's five media tools are `attach_media_from_url`, `create_media_upload_url`, `upload_media`, `list_media` and `pick_media`.

**Stage three is the decision about going live.** The user can stop here and leave the draft waiting in Taplio, or can ask Claude to schedule it. Taplio states that nothing reaches LinkedIn until the user grants Claude permission to schedule or publish. By that statement, a user who has completed the first two stages without granting permission has a finished draft with its image and nothing yet posted.